`config-profile.md` is a reference file of the `onboarding` skill in Claude for Manufacturing, a plugin in the anthropics/claude-plugins-official repository. It lives at `plugins/claude-for-manufacturing/skills/onboarding/reference/config-profile.md` and describes itself as the contract for the config profile, the stored record of how a plant is set up. Every other skill in the plugin reads that profile by matching its headings. For that reason the headings and field names the file defines are not editable per plant.